`error C2259: 'MyDelegate': cannot instantiate abstract class` appears with the Zoom Video SDK for Windows when a delegate class has not implemented all of its pure virtual methods. The Zoom plugin's Build Errors Guide says to implement all 80+ methods in `IZoomVideoSDKDelegate`, giving unused ones empty implementations:

```cpp
class MyDelegate : public IZoomVideoSDKDelegate {
public:
    // Implement all methods, even if empty
    void onSessionJoin() override { /* your code */ }
    void onSessionLeave() override {}
    void onError(ZoomVideoSDKErrors, int) override {}
    void onUserJoin(IZoomVideoSDKUserHelper*, IVideoSDKVector<IZoomVideoSDKUser*>*) override {}
    // ... all 80+ methods
};
```